**Swapping in the earlier Claude for M365 store on Windows**

The swap replaces the store that Claude for M365 currently reads (its IndexedDB folders of chats and skills) with a copy of the earlier one. With Office closed and no `.bak` names present in the in-use `Default\IndexedDB` folder, append `.bak` to each of these that exists:

```
https_pivot.claude.ai_0.indexeddb.leveldb
https_pivot.claude.ai_0.indexeddb.blob
https_pivot.claude.ai_0
```

Verify every rename before going further. Should one fail, strip `.bak` from the folders renamed in this step and stop. Otherwise, copy in the earlier store's `.leveldb` and `.blob` folders, keeping their original names.